**What does `chatAdvancedFileAnalysisEnabled` do, and when does it count?**

In Claude Desktop on third-party (3P), the key allows code execution in the advanced file analysis sandbox, an isolated local VM. Claude can then run code on attached files and, for a conversation inside a project, on files in the project's folders. The default is off.

It applies only where `desktopHome` is unset and Unified Claude, the combined chats-and-tasks experience, is off, for example in some earlier versions. Even there it has no effect unless Chat is enabled with `chatTabEnabled`. Claude Desktop ignores the key when `desktopHome` is `off` or Unified Claude is on. On a device that can run Claude's virtual machine, Unified Claude turns on advanced file analysis even where the key is `false`.